The identifier that a connector-related beta call expects in the Anthropic Go SDK depends on the resource under `client.Beta.Organization`. Fetching a connector or listing its RBAC (role-based access control) roles uses the `connector_id` path parameter, passed as `connectorID`. Acting on one connector request or one connector request block uses `directory_connector_id`, passed as `directoryConnectorID`. Here `client` is the SDK client and `ctx` is a `context.Context`:

```go
var roleParams anthropic.BetaOrganizationConnectorRBACRoleListParams
roles, err := client.Beta.Organization.Connectors.RBACRoles.List(ctx, connectorID, roleParams)

var blockParams anthropic.BetaOrganizationConnectorRequestBlockGetParams
block, err := client.Beta.Organization.ConnectorRequestBlocks.Get(ctx, directoryConnectorID, blockParams)
```